Inference hooks defaults, for an endpoint that a Claude Enterprise organization has just saved, are as follows. **Mode** is **Allow the request**, and the prompt verdict timeout is 5,000ms. **Check prompts and tool calls** and **Validate tool calls** are on, while **Check files** and **Send file content**, which belong to the beta file checks, are off. None of these switches sends anything to the AI security server until **Enforce verdicts** is turned on.